After each tweak to a veterinary clinic's follow-up agent, its developer pastes a fresh version number into the scheduled job that runs it. `ant apply` (`ant` CLI 1.30.0 or later), which creates and updates Claude API resources from repository files, removes that chore. Where the API expects another resource's ID, the file gives a relative path:

```markdown
---
name: Morning follow-ups
agent: ../agents/followup.md
environment_id: ../environments/cloud.yaml
resources:
  - path: ../memory_stores/patient-notes.yaml
    access: read_write
---

Draft follow-up messages for yesterday's visits.
```

Agent and skill references get pinned to whichever version `ant apply` just applied. Editing `agents/followup.md`, or a skill it lists, therefore updates every resource that references it during that same run. The `resources` entry shows that a path may also sit inside an object, and sibling keys such as `access` are preserved.